Content behind a symlink can go unmasked on Linux when the link's target cannot be looked at and the deny pattern only passes through the link on its way to deeper matches. In that case the `denyRead` expansion of Anthropic Sandbox Runtime (srt) leaves the link unfollowed and denies nothing for it. The outcome differs when the pattern matches the link directly: srt then denies it using the link's own spelling.